**How to register an AWS KMS key with the Claude API**

To create a CMEK (customer-managed encryption key) config for a key in AWS KMS, call Create External Key, `POST /v1/organizations/external_keys`. The config will be owned by your organization.

1. Copy the full ARN of the KMS key. It goes in `kms_arn`, which accepts at most 2048 characters. If you are on Claude Platform on AWS, do not use an alias ARN, since those are rejected, and confirm that your organization's own key is a single-Region key.
2. Build `provider_config`, the only required body parameter, with `type` set to `"aws"` and your `kms_arn`.
3. Decide whether to send `region`. It is optional, and the API derives it from `kms_arn` when it is absent.
4. Skip `role_arn`. That IAM role ARN field is deprecated and its value is ignored.
5. Add a `display_name` if you want a readable label. It must be between 1 and 255 characters. Without one, the returned `ExternalKey` shows `display_name` as null.

This request registers the organization's own key, so it has no `user_profile_id`:

```bash
curl https://api.anthropic.com/v1/organizations/external_keys \
    -H 'Content-Type: application/json' \
    -H 'anthropic-version: 2026-10-21' \
    -H "Authorization: Bearer $ANTHROPIC_API_KEY" \
    -d '{
          "provider_config": {
            "kms_arn": "arn:aws:kms:us-east-1:111122223333:key/abcd1234-5678-90ab-cdef-000011112222",
            "type": "aws"
          },
          "display_name": "prod-us-key"
        }'
```

The `anthropic-version` header shown here is optional for this endpoint. Besides `display_name`, the two other optional body parameters are `geo` and `user_profile_id`.